**Am I right that I can still describe the person moving in a Seedance prompt, just not the camera?**

You are. The QuickDesign skill in anthropics/claude-plugins-community separates two kinds of lines in its first-frame reference for Seedance R2V (reference-to-video; QuickDesign's CLI lists Seedance 2.0). Action lines say what the subject does, and QuickDesign reports that Seedance respects them well. Camera-motion lines say how the lens moves, and QuickDesign reports that Seedance ignores or randomizes them. Subtle character motion tied to a specific beat is therefore fine, as in "Her head turns toward the camera with a soft smile". A line like "The camera slowly orbits around her" is pure camera direction, which QuickDesign marks as unreliable.